**Before you create another setup token, rule out these cases**

Replacing the token is wasted effort for some MCP tunnel setup failures in Claude Enterprise. If one of your organization's restrictions blocks setup, review every restriction in use; for Tenant Restrictions and the IP allowlist, the fixes for `HTTP 403 Forbidden` apply. That case shows up as a 403 with a message other than `Tunnel management API is not enabled` or `Permission denied`. The other case asks only for a later retry with the token you already have, and its status is 503.